Before approving a project, the finance lead at an auto-parts wholesaler asks what it will cost to classify the whole catalog with Claude. The developer's spreadsheet assumes that the long category list, repeated in every request, is read at a discount every time after the first.

That assumption is too firm. The plan combines the Message Batches API, for asynchronous bulk requests, with prompt caching, where shared content is marked with `cache_control`. In batches, cache hits are best-effort, because requests run asynchronously and concurrently. Users typically see hit rates from 30 percent to 98 percent, depending on their traffic patterns.

The spreadsheet should therefore model a range, with a low case at 30 percent and a high case at 98 percent. Identical `cache_control` blocks in every request and a steady stream of requests improve the likelihood of hits.